**My scheduled deployment paused itself and the last run says `agent_archived_error`. But the agent isn't archived. Why?**

Check the subagents that your agent references. In Claude Managed Agents (beta), when a scheduled deployment's agent points to a subagent that has been archived, the next trigger records a failed run with `error.type: "agent_archived_error"` and then pauses the deployment. Had the main agent itself been archived, you would see something else: the deployment would be archived too, with no run recorded. To recover, update the agent to remove or replace the archived subagent, update the deployment with the same agent ID in `agent` so it moves to the latest agent version, and unpause it.